**Our ops box is Linux on Arm and my laptop is an Apple silicon Mac. Can either one create environment keys for self-hosted Claude Managed Agents?**

Both can. The tool for the job is `cma-server-admin`, the admin CLI, which creates environments and their environment keys. It runs on Linux (x86-64 and Arm) and on macOS on Apple silicon.

An environment key is the credential held by workers that poll the server, and it authenticates one environment's work queue and that environment's sessions. The admin CLI itself holds a different credential, the server API key, which setup generates and which authenticates requests to your server. Keep the name distinct from `cma-server`, the server that serves the API and runs the agent loop.